**Inside `execute_with_timeout`**

`execute_with_timeout` is a sample Python function for applications implementing the Claude API bash tool (`bash_20250124`). It expects `session` to wrap a bash process started in its own process group (`start_new_session=True`), with `execute_command` and `restart` methods. The command runs on a single worker thread; a timeout kills the whole group and replaces the session.

```python
import concurrent.futures
import os
import signal


def execute_with_timeout(session, command, timeout=30):
    with concurrent.futures.ThreadPoolExecutor(max_workers=1) as pool:
        future = pool.submit(session.execute_command, command)
        try:
            return future.result(timeout=timeout)
        except concurrent.futures.TimeoutError:
            os.killpg(session.process.pid, signal.SIGKILL)
            session.restart()
            return f"Error: command did not finish within {timeout} seconds"
```

Return that last string to Claude as an error `tool_result`.